**What a database-grounded review agent needs**

An agent that decides cases from live data has to reach the database safely, find evidence, stop for a person on risky calls and leave a record. On Claude Managed Agents with MongoDB Atlas, safe access comes from a credential-safe data path. Evidence comes from vector (`$vectorSearch`), full-text (`$search`), hybrid reciprocal rank fusion or RRF (`$rankFusion`) and graph (`$graphLookup`) pipeline builders. The stop is the platform's native `requires_action` human pause. The record is decisions, an append-only audit trail and AP2 receipts, written to the retrieval cluster itself. The Claude Cookbook labels these parts connect, retrieve, gate and persist.